**Why a proxied Claude Desktop device uses a 24-hour relaunch window**

An administrator may set a relaunch window in the Enterprise Admin Console and find that some Claude Desktop devices use 24 hours anyway. Check what their managed profile holds, meaning the macOS configuration profile, Windows registry policy, or Linux `/etc/claude-desktop/managed-settings.json` file. If it has the network proxy keys and nothing else, the device disregards the console's value and takes the 24-hour default. The key affected is `relaunchEnforcementHours`.